An exit multiple applied to last-twelve-months (LTM) EBITDA when next-twelve-months (NTM) was intended, or the reverse, is one error to look for in a leveraged buyout model. Others are fees and expenses left in Day 1 equity, returns that omit management rollover, payment-in-kind (PIK) interest that never accrues to principal, and debt paydown out of step with the cash sweep mechanics. This LBO list is part of the model-scope audit in the `audit-xls` skill of Anthropic's earnings-reviewer plugin, in anthropics/financial-services.